**I'm new to Claude Platform. How do I ask for faster output, and is that feature generally available?**

The feature is fast mode, which runs the same Claude model with a faster inference configuration for up to 2.5x higher output tokens per second at premium pricing. Its status depends on model and platform: some combinations are available, while Claude Opus 5 is in research preview.

In the Messages API, set `speed: "fast"` on the request. In Managed Agents, set `speed: "fast"` on the agent's model object. Microsoft Foundry differs, because the deployment sets the speed there. This Python SDK call uses Claude Opus 5.5 on the Claude API:

```python
client = anthropic.Anthropic()

response = client.messages.create(
    model="claude-opus-5-5",
    max_tokens=1024,
    speed="fast",
    messages=[{"role": "user", "content": "Hello"}],
)
```